An organization that needs Claude Desktop extensions turned off on a particular computer needs more than a list of approved extensions. On Team and Enterprise plans, the allowlist of desktop extensions isn't meant to be the only control over what runs on a machine, and a person who tampers with an extension's local MCP file contents after installing it isn't stopped by the list. The control for switching extensions off on the computer itself is a device key, which an IT administrator delivers with a device management tool.